A lab technician keeps his scripts in Ubuntu under Windows Subsystem for Linux (WSL 2) and is used to reaching machines with SSH. Claude Science supports remote control for WSL, with code in a sandbox, but he can also connect over SSH. In the Ubuntu terminal, he runs:

```bash
sudo apt install openssh-server bubblewrap
sudo service ssh start
hostname -I
```

The last command prints Ubuntu's address. In the Claude desktop app (version 18.57950 or later), he opens **Science**, selects **Add compute** under **Remote compute**, then **Connect over SSH instead** if it appears, and **Add SSH connection**. For the SSH host, he enters his Ubuntu username and that address as `username@address`. He selects **Trust and connect** and enters his Ubuntu password.

This route carries more risk than remote control. Over SSH, shell commands run with no sandbox, and they can change his Windows files too.